EULER, the partner program plugin in the Claude marketplace, includes three partner contact and portal tools:

- `list_partner_contacts`
- `create_partner_contact`
- `invite_partners_to_portal`

Its tool list continues with four more:

- `flows`
- `flows_manage`
- `quizzes`
- `quizzes_manage`

These seven names appear consecutively, in the order shown, among the 24 tools that EULER lists for use with Claude.